**How are claims tied to their sources in the response?**

*I expected Claude to return one answer string with a bibliography at the bottom. I want to show a source under each statement in my app. Do I have to work out the pairing myself?*

The pairing is already in the response structure. With citations enabled on your documents, a Claude API response might include multiple text blocks rather than a single one. Each text block can contain a claim that Claude makes together with a list of citations supporting that claim. To build your display, go through every text block, render its text, and show any citations it carries underneath. Each citation references a specific location in one of your source documents.